**Q: Trigger phrases for the corporate-legal board-minutes skill?**

The board-minutes skill in the corporate-legal plugin of Anthropic's claude-for-legal repository lists five trigger phrases: "board minutes", "draft minutes", "upcoming board meeting", "committee minutes" and "written consent". A typed phrase is not the only route. The skill can also be triggered by calendar detection of an upcoming board or committee event. "Written consent" appears on the list because the skill handles written consents in lieu of meetings as well as minutes for meetings of the board or its committees.